**I've heard that Claude Managed Agents takes care of the plumbing you'd normally write yourself when building an agent. Is that right, and what plumbing does it mean?**

Yes, that matches how Anthropic describes it. In its description of a Code w/ Claude 2026 session, Anthropic says that building agents used to mean spending development cycles on four things: secure infrastructure, state management, permissioning, and reworking your agent loops for every model upgrade. Managed Agents, which is on the Claude Platform, now handles that layer for you, according to Anthropic. The last item on the list is recurring work, since it came back with each model upgrade. The session where this description appears is titled "How to get to production faster with Claude Managed Agents."